**I just installed `claude-agent-sdk` for Python. Where do I configure things like tools, the system prompt and permissions, and how much of it is required?**

All of that goes in `ClaudeAgentOptions`, the configuration dataclass for Claude Code queries. Every field has a default, so you set only what you need:

```python
from claude_agent_sdk import ClaudeAgentOptions

options = ClaudeAgentOptions(
    system_prompt="You are an expert Python developer",
    permission_mode="acceptEdits",
)
```

Tool selection involves `tools`, `allowed_tools` and `disallowed_tools`. MCP servers are set through `mcp_servers` and `strict_mcp_config`, and the prompt through `system_prompt`. Permission and control fields include `permission_mode`, `permission_prompt_tool_name`, `can_use_tool`, `hooks`, `sandbox` and `ask_when_auto_mode_cannot_check`. Note that `allowed_tools` auto-approves tools and does not restrict Claude to them; use `disallowed_tools` to block a tool.